**Telling a 400 from a 404 in my error handler**

*Compliance API, Security posture endpoint. I want log messages that point at the fix. What triggers 400, what triggers 404?*

A 400 comes back in two request-shape cases: the `anthropic-version` header is absent, or the URL carries a query parameter. The endpoint accepts no query parameters at all, so a single one of any name is enough to fail the call. A 404 comes back when the `organization_id` in the path is any value other than the `uuid` of a linked organization, as returned by List organizations. For these cases, a useful 400 message says to check the version header and strip the query string, and a useful 404 message says to compare the ID with the List organizations output.